# Three recovery commands for Remote Control in Claude Code

Remote Control gives claude.ai/code and the Claude mobile app a window into a Claude Code session on a local machine. Several of its error messages can be grouped by the command that resolves them: `/login`, `/remote-control`, or `claude update`.

`/login` resolves two problems with Trusted Devices, a Remote Control requirement that an organization can enable. `Your organization requires Trusted Devices for Remote Control, but this device is not enrolled` appears when the organization has it enabled and the machine has yet to enroll. Signing in performs the enrollment, so `/login` is the fix. `session expired for trusted-device check` appears once a sign-in is older than 18 hours. Here `/login` is one option, and the other is confirming by passkey, Windows Hello, Touch ID, or Face ID at the prompt shown by claude.ai or the mobile app.

`/remote-control` is the answer to `Remote Control could not verify the signed-in account — run /remote-control to reconnect`. The message mentions the account, yet the fix is the one used for `Previous session is unavailable`: running `/remote-control` starts a new Remote Control session under the current login.

`claude update` is needed for `Remote Control got an unexpected server response`. In that case the server accepted a request to create the remote session or fetch its credentials, but the installed Claude Code version could not read the form of the reply. The user exits Claude Code and runs the following in the shell:

```bash
claude update
claude --continue
```

With the conversation resumed, `/remote-control` reconnects the session.